Some Claude API request values can take one of several shapes; a tool definition is one case. The Anthropic Go SDK models the choice as a struct in which you fill exactly one variant field and leave the others at zero. The filled field is what gets serialized. You can recognize these variant fields by their `Of` prefix, as with `OfBashTool20250124` on the union struct `anthropic.ToolUnionParam`:

```go
Tools: []anthropic.ToolUnionParam{{
	OfBashTool20250124: &anthropic.ToolBash20250124Param{
		Type: "bash_20250124",
		Name: "bash",
	},
}},
```